**`IMPORTER_EXIT` and other import failure codes**

`IMPORTER_EXIT` is an example of the code that the import wizard in Claude Desktop on third-party (3P) shows when an import fails and it has no specific message for the cause. The code accompanies **Import failed**, **Your claude.ai export didn’t import**, or **Couldn’t import this export**. Seeing it doesn't prove the claude.ai export is bad, since the export can still be valid. For users who can import only by signing in, the message asks them to sign in and fetch the export again.